Imagine bringing back the PostgreSQL database of a self-hosted Claude Managed Agents server from a backup. The credentials that the server stored are encrypted, and the restored database needs the key that encrypted them. For that reason, the Kubernetes install has you print the key with `echo "$ENCRYPTION_KEY"` and hold a copy off the cluster. It comes from `openssl rand -base64 32`. On the cluster, it sits next to `CMA_SERVER__API_KEY` (made by `openssl rand -hex 32`) in the Secret `cma-server-keys`, namespace `cma-server`, under the name `CMA_STORE__CREDENTIALS_ENCRYPTION_KEY`.